**Q: Claude Desktop stopped working with our company's LLM gateway. Where do I even begin?**

Begin with the exact message the app shows. For Claude Desktop on third-party (3P) with an LLM gateway, troubleshooting is organized around those messages, and gateway errors fall into five groups: sign-in, certificate, model picker, context window and Auto mode problems.

Copy the wording precisely, including any code in parentheses. `OIDC discovery failed (HTTP 404)` points to a wrong `issuer` value, while `Token exchange failed (HTTP 401)` usually points to the way the application is registered with your identity provider. Both are sign-in errors, but the fixes differ. Problems that aren't specific to a gateway belong to general installation and setup troubleshooting, and cards about billing or limits relate to spend limits on the gateway.